A Slack workspace or channel in Claude Tag can either follow the version chosen one level up, using `Inherit`, or be set to `New` itself. The organization-wide Slack page has `New` without the `Inherit` option. Both choices belong to `Claude Tag version`, found under each page's Advanced tab. An admin on the Team plan whose organization has only the single `Enable Claude Tag in Slack` switch on the Slack page won't find the setting, because those organizations don't have it.